**Q: One flat stream of events for the whole agent run, right? That's how I pictured streaming with Claude's SDK tool runner.**

It's two levels, not one. The tool runner (beta) runs your tools and handles the request/response cycle, so it works in turns, and a turn is one API call. The outer iteration hands you one stream per turn. The inner iteration walks through the events of that stream. Python, TypeScript, C#, Go, Java and Ruby all share this shape. Ruby shows it compactly, given a runner from `client.beta.messages.tool_runner`:

```ruby
runner.each_streaming do |stream|   # one stream per turn
  stream.each do |event|            # events in that turn
    case event
    when Anthropic::Streaming::TextEvent
      print event.text
    end
  end
  puts
end
```

Code that should run once per turn, such as the `puts` that ends the line here, goes after the inner loop and inside the outer one.